Sofia maintains the monitoring stack, and she has been asked to watch the proxy pod that the team's Claude Code sessions pass through. Neither her monitoring nor the Kubernetes probe can connect to its health port.

The Claude Code self-hosted Agent Proxy has a health listener, separate from the listener that runners use. Probes and monitoring can't reach `127.0.0.1` inside the pod, so the health listener needs an address they can reach. Sofia sets the `SELF_HOSTED_AGENT_PROXY_HEALTH_ADDR` environment variable to `:8081` in the container:

```yaml
env:
  - name: SELF_HOSTED_AGENT_PROXY_HEALTH_ADDR
    value: ":8081"
```

The example Deployment's readiness probe then calls `/readyz` on port 8081. Once the port is reachable, she opens it only to monitoring, probes, and load balancer health checks, and enforces that limit with a NetworkPolicy.